`output_config={"effort": "low"}` can be set on a request in the Claude Message Batches API. In the Anthropic Python SDK it goes inside `MessageCreateParamsNonStreaming`, next to `model`, `max_tokens` and `messages`. This one-word sentiment classification request on Claude Haiku 5.5 uses it together with `max_tokens=1024`:

```python
Request(
    custom_id="classify-0",
    params=MessageCreateParamsNonStreaming(
        model="claude-haiku-5-5",
        max_tokens=1024,
        output_config={"effort": "low"},
        messages=[{
            "role": "user",
            "content": f"Classify as positive/negative/neutral (one word): {text}"
        }]
    )
)
```